**Q: My Linux app on the Zoom Video SDK just prints "Failed to join session" and nothing else. I've been staring at it for an hour. Where do I even start?**

Start with the JWT, the signed token that your app presents to join. The Linux troubleshooting guide in the Zoom plugin, a partner-built Claude plugin in anthropics/knowledge-work-plugins, lists four causes for "Failed to join session" when no error details come with it:

1. The JWT token is invalid.
2. The session name doesn't match the JWT's `tpc` claim.
3. The SDK credentials are wrong.
4. The token has expired.

The guide's fix is to regenerate the JWT, with `tpc` set to the exact session name. If the message you see is "Authentication failed" instead, the guide says to verify the SDK_KEY and SDK_SECRET values used when generating the JWT.